A serious adverse event is one example of a circumstance in which a trial's blind might be broken for an individual or for every participant. Protocols should spell out such circumstances in advance, along with who may unblind and when, the criteria for breaking the blind or participant code, the timing and procedures for planned and unplanned code breaks, how codes and blinding are maintained, and who receives reports of intentional or unintentional unblinding. These expectations come from Section 6.3 of the NIH-FDA Phase 2 and 3 protocol template in Anthropic's anthropics/healthcare repository.